Describing an MCP server to Claude Code in a GitHub Actions run means stating its command, its arguments and its environment variables. In the format shown for `anthropics/claude-code-base-action` (the Claude Code Base Action), these become `command` (for example `"node"`), `args` (an array such as `["./server.js"]`) and `env` (an object such as `{"API_KEY": "your-api-key"}`). The three fields are grouped under the server's name, and every named server sits in the config file's top-level `mcpServers` object:

```json
{"mcpServers": {"server-name": {"command": "node", "args": ["./server.js"], "env": {"API_KEY": "your-api-key"}}}}
```